A car wash chain's login server answers token requests on the same port as an internal service that accepts anything from the office network. Asked about it, the server's owner says, "Probably fine, I'm not sure." The operator is setting up workload authorization grants (WAG, in beta), which give each agent on self-hosted Claude Managed Agents its own OAuth token.

The operator should stop. Before any hosts are allowed, both the authorization server's owner and the MCP server's owner must confirm that no port needed for grants has a service that trusts requests from your network. If either can't, the standard steps don't cover the case.

Anyone who can save an agent or start a session can have the server send MCP requests to any path on allowed hosts and ports. The `urls` setting doesn't limit those requests. The documentation in the release's archive covers other protections.